**The "Validate file existence" practice for plugin commands**

"Validate file existence" is a best practice in the plugin-dev plugin's command-development reference that recommends checking for a plugin file before loading it in a Claude Code command. The command allows `Bash(test:*)` and `Read`, runs `test -f` against a path under `${CLAUDE_PLUGIN_ROOT}` (the plugin's absolute directory), loads the config when it exists, and falls back to defaults otherwise.

```markdown
---
description: Use plugin config if exists
allowed-tools: Bash(test:*), Read
---

!`test -f ${CLAUDE_PLUGIN_ROOT}/config.json && echo "exists" || echo "missing"`

If config exists, load it: @${CLAUDE_PLUGIN_ROOT}/config.json
Otherwise, use defaults...
```